**Inherited a Claude API org from a colleague who left. Using the Python SDK, how do I see where its organization webhooks are pointed and whether they're on?**

Put an Admin API key in the `ANTHROPIC_API_KEY` environment variable, then list the endpoints and loop over them:

```python
import anthropic

client = anthropic.Anthropic()

endpoints = client.beta.organization.webhooks.list()

for endpoint in endpoints:
    print(f"{endpoint.id}: {endpoint.url} ({endpoint.state})")
```

Each printed line gives the endpoint's ID, which starts with `wep_`, the URL where Anthropic sends events, and the `state`, either `enabled` or `disabled`. Organization webhooks are in beta, and the SDK supplies the required `anthropic-beta: webhooks-2026-10-07` header. A `404` can mean that the organization doesn't have organization webhooks turned on.